# How to bring a new team onto Claude Enterprise

These steps are for an administrator who is extending an existing Claude Enterprise deployment to another team.

1. **Choose the team.** Give priority to teams with a strong use case fit and with willing champions, the early adopters who help drive uptake among their peers.
2. **Assess its needs.** A brief assessment is enough to identify the high-value workflows.
3. **Provision seats and onboard.** Include Claude Code if the team consists of developers, and tailor the onboarding to the team.
4. **Appoint a local champion.** This person drives adoption and passes early wins on to the rest of the organization.
5. **Introduce the internal support channels.** Anthropic recommends five:
   - a Slack or Teams channel dedicated to Claude questions and tips
   - weekly office hours run with champions or power users
   - IT helpdesk integration for access and technical issues
   - monthly user group meetings for sharing best practices
   - a separate Claude Code support channel for developer-specific questions
6. **Include the team in the feedback loops.** Periodic user surveys, champion roundtables and usage analytics reviews reveal what works and what needs attention.
7. **Keep onboarding current.** Refresh training materials every quarter so that they reflect new features and lessons learned, and make Claude onboarding part of standard new hire orientation.
8. **Look back before moving on.** Consider a brief retrospective at each phase of the rollout, built on three questions. What use cases emerged? What barriers remain? What should change for the next phase?